A chemistry quiz generator sends requests to Claude Fable 5.2 (`claude-fable-5-2`) with a backup model configured to take over after a policy decline. The developer wants a log line showing each handoff: which model said no and which one carried on.

With the Claude API's server-side refusal fallbacks (beta `server-side-fallback-2026-07-01`, `fallbacks` parameter), `response.content` marks the switch points. It holds one block of type `"fallback"` for each model that ran and declined in that turn. In the Python SDK, `block.from_.model`, with a trailing underscore on `from_`, is the model that declined, and `block.to.model` is the one that continued:

```python
for block in response.content:
    if block.type == "fallback":
        print(f"{block.from_.model} declined; {block.to.model} continued")
```

Sticky turns can be served by the fallback model while carrying no such block, so these blocks record switches rather than every fallback-served turn.